**Q: I'm writing the root script that pulls secrets from our secret manager into files for Claude Code's self-hosted Agent Proxy. What should it authenticate as?**

Have it sign in as the VM's own identity. That identity may read the secrets the script copies and no others.

Grant it nothing else, either. Any process on the VM can use the VM's identity, not just your script, so every extra permission you attach becomes available to whatever else runs on that machine.

This root script is how the self-hosted Agent Proxy gets values from a secret manager other than AWS Secrets Manager or Google Cloud Secret Manager, which the proxy reads itself. The script copies each secret into a file, and the proxy's secrets file names each one with `file:`.